Enablement for Claude in an organization should be hands-on-keyboard when possible, since the value shows up in doing rather than watching. Those designing it should reference Anthropic's research-backed AI Fluency principles. The progression has three steps: users complete a single task with a connector, then build competence with skills and plugins, then reach the point where Claude runs workflows for them automatically. The first step is the Activation phase, which gets every user from zero to a first successful task with a connector.